**Q: We manage Claude Desktop from the Enterprise Admin Console. I assumed that an outdated app that can't read our object entries just blocks everything. Is that safe to rely on?**

It isn't safe. For Claude Desktop on third-party (3P), the Enterprise Admin Console sends no object entries of `allowedEgressHosts` to versions before 20.3155.0. Object entries are the ones written with `host` plus `tools` or `surfaces`, such as `{ "host": "*", "tools": ["WebFetch"] }`.

When the list in the console holds nothing but objects, the earlier version gets no list at all, which differs from getting an empty list. As a result, nothing limits which sites Claude opens in that version's built-in browser. Add object entries in the console only after your devices run Claude Desktop 20.3155.0 or later.